# Decision guide: Zoom UI Toolkit or raw Video SDK

The partner-built Zoom plugin for Claude, published in the anthropics/knowledge-work-plugins GitHub repository, includes a guide on pre-built video UI. It describes two ways to put video conferencing into a web application. The first is the Zoom Video SDK UI Toolkit, a collection of ready-made interface components that spares a team from building custom UI from scratch. The guide calls it a complete, production-ready video interface that works across frameworks. The second is the raw Zoom Video SDK.

The two options are layers of the same stack. The UI Toolkit sits in the application's frontend and supplies the video grid or gallery, control bar, chat panel, participants list and settings panel. Beneath it, the Video SDK acts as the engine for WebRTC, media processing and session management.

**The guide recommends the UI Toolkit when:**

- Video conferencing is needed fast, in hours rather than weeks.
- The product should have Zoom-like UI consistency.
- The team lacks the resources to build a custom video UI.
- Standard features are needed: chat, share, participants and settings.
- The solution should be framework-agnostic, covering React, Vue, Angular or vanilla JS.

**The guide points to the raw Video SDK when:**

- The project needs complete custom control of the UI.
- The video experience being built is non-standard.
- The application needs access to raw video or audio data for processing.
- The team wants a custom rendering pipeline.

By these criteria, a small Vue team that wants ordinary calls with chat and screen sharing fits the toolkit. A team that plans to process raw audio data fits the raw SDK.